Capturing institutional knowledge "before it's lost" is the purpose Anthropic gives for one modernization task. The task takes legacy code that has no documentation and produces modern documentation from it. Anthropic says teams do this with Claude Code, and its code modernization page lists it as "documentation generation," one of five ways teams eliminate technical debt faster.